# How to read session and thread events in the beta Bedrock API

The beta Bedrock API exposes events at two levels: for a whole session, and for a single thread within a session. Each level offers a list endpoint and a stream endpoint.

**1. Read the session's events.** Use the first request to list them and the second to stream them.

```
GET /anthropic/v1/sessions/{session_id}/events
GET /anthropic/v1/sessions/{session_id}/events/stream
```

**2. Find the thread you want.** List the session's threads, or fetch one by its `thread_id`.

```
GET /anthropic/v1/sessions/{session_id}/threads
GET /anthropic/v1/sessions/{session_id}/threads/{thread_id}
```

**3. Read that thread's events.** The list path ends in `/events`. The stream path ends in `/stream` directly after the thread identifier, so it does not repeat the `/events/stream` ending that the session uses.

```
GET /anthropic/v1/sessions/{session_id}/threads/{thread_id}/events
GET /anthropic/v1/sessions/{session_id}/threads/{thread_id}/stream
```

**4. Handle both tool result types.** The result of a built-in tool call can be a `user.tool_result` event or an `agent.tool_result` event. This holds for all four event endpoints, whether you list or stream and whether you read a session or a thread. Code that matches only one of the two types can miss results, so write the handler to accept both.

**5. Archive a thread when you want to.** Archiving is a `POST` to the thread's path with an `/archive` suffix.

```
POST /anthropic/v1/sessions/{session_id}/threads/{thread_id}/archive
```